**I'm new to the Claude API's compliance feed. When it says a deployment changed, how do I tell which deployment it was?**

Read the `deployment_id` field. Each activity from `GET /v1/compliance/activities` whose type begins with `platform_agent_deployment_` includes it, whether the agent deployment was created, updated, archived, deleted, paused, resumed or run on demand. It is a required string that looks like "depl_01HX...". A trimmed activity, with `actor` and the optional `id`, date, organization and workspace fields omitted, looks like this:

```json
{
  "type": "platform_agent_deployment_updated",
  "deployment_id": "depl_01HX..."
}
```

Don't mix it up with `id`, which is a separate, optional field on the activity. To gather the history of one agent deployment, group the activities by `deployment_id`.